An engineering lead is about to review a teammate's design for a service that books Zoom meetings in bulk for a chain of fitness studios. He wants a short list of concerns to check the proposal against.

The Zoom plugin in anthropics/knowledge-work-plugins supplies one in its reference "Distributed Meeting Creation and Event Processing with Fallbacks", which rests on five core considerations:

1. Separation of planes: meeting creation and update calls are kept apart from webhook handling.
2. Idempotency and dedupe: each create request carries a caller's key, and repeated events are filtered out.
3. Token isolation: a central token broker works under a distributed lock.
4. Backpressure and queueing: commands and events are queued, with a dead letter queue for poison messages.
5. Fallback mechanisms: retries, a circuit breaker and a reconciliation poller.

He can go through the design and look for each of the five.